**Q: OK, I've found it: PingOne sends Claude the username for provisioning and the email for login. What exactly do I change?**

Point both mappings at PingOne's Email Address attribute. For a Claude Enterprise plan or Console organization using SCIM provisioning:

1. Go to Connections → Applications → [Claude app] and open Attribute Mappings.
2. For SCIM, map `emails[primary].value` to Email Address.
3. For SAML/OIDC, make sure the `email` attribute or claim maps to Email Address too.
4. Save the changes.

Saving does not repair existing records on its own. An incremental sync won't update them after a mapping change, so trigger a full provisioning cycle in the app's provisioning settings afterward.